**Design note: who governs what under Claude's Enterprise-managed auth**

Enterprise-managed auth, offered on Claude's Team and Enterprise plans, lets admins provision connector access centrally. Several parties take part, and the division of responsibility depends on the connector's identity source. Each connector is operated by a third party under its own terms, and so is the identity provider (IdP) if the organization uses one.

**IdP-managed auth: Claude relays.** The identity provider issues the authorization and Claude passes it along. Access decisions, scoping and the data a connector can reach are governed by the identity provider's policies and the connected service's permissions, not by Anthropic.

**Claude-issued auth (beta): Claude signs.** Claude signs the sign-in for people who are current members of the organization. At the admin's instruction, Anthropic sends the connector two things for each member: an email address and a unique identifier. The check Claude performs is narrow. It covers organization membership only, and leaves out single sign-on (SSO), multi-factor authentication (MFA) and the connector's own sign-in rules. Access decisions, scoping and reachable data are governed by the organization's Claude settings together with the connected service's permissions.

**Tokens.** The connected authorization server manages token lifetimes and lifecycle in both cases. With IdP-managed auth, the identity provider shares that role.

The connected service's permissions appear in both arrangements. What changes is the other governing party: identity provider policies in one case, Claude settings in the other. An admin asking why a member can or cannot reach certain data through a connector should therefore examine the service's permissions plus whichever of those two matches the connector's identity source.